Some settings of Anthropic's Terraform provider, including the AWS and Google Cloud ones, are valid only in combination with each other. The provider's compatibility check gets these combinations from entries called seeds, and a contributor who introduces another setting of that type is expected to supply a seed alongside it. The seeds are stored in `seeds.json` under `tools/tfcompat`, where `tfcompat` in the anthropics/terraform-provider-anthropic repository reads them.